# Mentoring email: reviving an old Claude Sonnet 3.7 script

Hi Noor,

The Python report generator you inherited calls the Messages API with Claude Sonnet 3.7. To bring it to Claude Sonnet 5.6, use the migration steps for Claude Sonnet 4, which also cover the Sonnet models released before it. Those steps apply to Messages API code. Claude Managed Agents has its own procedure for moving an agent.

Start by asking Claude for a report that leaves the files alone:

```text
/claude-api list what breaks moving to claude-sonnet-5-6. Don’t edit code.
```

Expect four kinds of settings to matter, because each returns errors on Claude Sonnet 5.6 for code on the Claude Sonnet 4 path, as well as code from Claude Sonnet 4.5 or Claude Haiku 4.5:

- Thinking budgets.
- Sampling parameters: `temperature`, `top_p` and `top_k`.
- Prefill, meaning a prefilled assistant turn at the end of `messages`.
- Forced tool use, meaning a tool choice of `any` or `tool`.

If you later handle our Claude Sonnet 4.6 script, its newly failing settings are thinking budgets, sampling parameters and forced tool use.

Don't search for a dated ID in the style of `claude-sonnet-4-20250514`. The new one is `claude-sonnet-5-6`. It is fixed, and no separate alias exists. Should your editor find no SDK constant for the model, update the SDK to its latest version.

The finished call should resemble this:

```python
client = anthropic.Anthropic()

response = client.messages.create(
    model="claude-sonnet-5-6",
    max_tokens=4096,
    messages=[{"role": "user", "content": "Summarize this week's sales figures"}],
    output_config={"effort": "medium"},
)
```

To have Claude make the edits, run `/claude-api migrate this project to claude-sonnet-5-6`.

Best,
Elias